Priya runs the technical side of a bicycle repair chain. Staff ask Claude whether a part is in stock, and her current workaround is to paste inventory numbers into the chat by hand. She wants Claude to be able to look up stock itself, which it cannot do in her setup today.

What she wants is an additional capability for Claude, and on an MCP (Model Context Protocol) server that need maps to tools. Of the three core primitives (tools, resources and prompts), tools are the one to use for extending what Claude can do. Priya would build the stock lookup as a tool on her MCP server. Claude then decides when to call it and works directly with the result it returns.